# Annotated reading: what a reviewer learns from the EFS template's review copy

Anthropic publishes `customer-bucket-setup.yaml`, the CloudFormation template for a customer-held Amazon S3 bucket under Enterprise Frontier Safeguards (EFS), so that teams can inspect it. The copy has `o-xxxxxxxxxx` where Anthropic's AWS organization ID belongs, so it cannot serve as a deployment. Only the Claude Console's file is run.

**The key.**

```yaml
RetentionKey:
  Type: AWS::KMS::Key
  DeletionPolicy: RetainExceptOnCreate
  UpdateReplacePolicy: Retain
```

This is a `SYMMETRIC_DEFAULT` KMS key with rotation enabled, and the account root administers it. The bucket carries the same two policies. Deleting the stack therefore ends Anthropic's access but leaves the bucket, its policy, its lifecycle rules and the key in place. Retained data stays until the customer deletes it. Read "Stop using your bucket" in the documentation before deleting.

**The bucket.** Versioning is on, all four public-access blocks are true, and the tag `anthropic-efs-template-version` is "2". Default encryption is `aws:kms` with a bucket key. Daily S3 Inventory reports list all object versions under `slab/`, `media/`, `safeguards-data/slab/` and `safeguards-data/media/`. They land in the same bucket's inventory prefixes and expire after 14 days.

**The roles.** A reviewer may notice permissions that look idle. Every stack creates all seven roles, used or not, so a later choice about what the bucket holds needs no stack update. Six statements were likewise unused by Anthropic when the file was written and exist for later use: `ListUnfinishedMultipartUploads`, `ReadInventoryManifests`, `ListInventoryReports`, `ReadBucketTags`, `ReadIntelligentTieringConfiguration` and `DescribeBucketKey`. One limit holds across all seven roles: none can write, change or delete the customer's review responses.